An operations analyst, Ravi, wants a quick look from his terminal at which encryption keys and storage buckets one customer has set for Claude on Google Cloud's Agent Platform, without writing a program.

One curl call to the Claude API retrieves the user profile's Google-managed data controls, with each region's status. He sets `USER_PROFILE_ID` to the profile's `uprof_...` ID and `ANTHROPIC_API_KEY` to his key, then runs:

```bash
curl https://api.anthropic.com/v1/user_profiles/$USER_PROFILE_ID/providers/google/data_controls \
    -H 'anthropic-version: 2026-10-21' \
    -H 'anthropic-beta: user-profiles-2026-09-04,google-managed-data-controls-2026-09-01' \
    -H "Authorization: Bearer $ANTHROPIC_API_KEY"
```

This endpoint is in beta, and requests must send `google-managed-data-controls-2026-09-01` in the `anthropic-beta` header. The command lists it after `user-profiles-2026-09-04`, separated by a comma. In the response, `cmek` holds the key settings and `storage` holds the bucket settings.